**My agent's data sits in a third-party system. What's the supported way to plug that in?** *First week with Claude Managed Agents, so tell me the caveats too.*

Use the MCP connector. MCP, the Model Context Protocol, is a standardized protocol, and connecting an MCP server lets a Managed Agents agent reach external tools, data sources and services.

There are two caveats. The connector is a beta feature, used under the beta header `managed-agents-2026-04-01`. It is also not eligible for zero data retention (ZDR), with one exception: self-hosted Managed Agents under Legacy ZDR. Sessions are stateful resources, so their transcripts persist until you delete them.